# Worked example: filling in a profile for a company that is "Both"

Suppose a lawyer runs the cold-start-interview skill from Anthropic's `ai-governance-legal` plugin (claude-for-legal repository) for a company that sells an AI product and also uses outside AI tools. Claude records the answers in the AI Governance Practice Profile template.

**Role.** The AI role field accepts Builder, Deployer or Both. With "Both", two profiles apply. Claude uses the builder profile for the type of AI built, customer segments, whether models are trained or fine-tuned, and whether AI makes consequential decisions. The deployer profile takes the AI tools in use, where AI touches the product or operations, and the vendor relationship owner.

**Tiers.** The template offers three risk tiers whose approval paths are placeholders to fill in. Going by its examples, staff use of an assistive drafting or internal productivity tool sits in Standard (team or department-head approval). Customer-facing AI, HR use cases and data-heavy tools sit in Elevated (legal/privacy review). A new AI product launch sits in High (C-suite or board level), alongside consequential automated decisions and biometric uses.

**Assessments.** The lawyer has no earlier impact assessment to share. The "Impact assessment house style" section still has fields for trigger, format, depth and sign-off, but its structure is a baseline instead of one drawn from a seed assessment, marked "Baseline structure. Update after completing first assessment."

**People.** Under Governance team and escalation, Claude enters the team, the vendor relationship owner and the AI risk owner (CISO, CPO, GC or a dedicated role). The matrix then lists handler, escalation target and timing for six issues: new use cases at standard, elevated and high tier, vendor AI incidents, regulator inquiries and employee AI misuse.